# Troubleshooting: my Cookbook RAG numbers differ from the published ones

This entry covers the Claude Cookbook guide "Retrieval augmented generation" of July 2, 2024, which evaluates its pipelines in a Python notebook and again with Promptfoo, an open source LLM evaluation toolkit.

**Symptom: Level 3 end-to-end accuracy is not 0.81.**
The published 81% on 100 questions, for summary indexing plus re-ranking with Claude, came from a run where Claude 3 Haiku wrote the answers and Claude 3.5 Sonnet judged them. Different absolute values are expected on current models. To inspect your own run, open the files that the evaluation saved: `evaluation_results_level_three.json`, `evaluation_results_detailed_level_three.csv` and `evaluation_results_level_three.png`.

**Symptom: the Promptfoo summary no longer shows the published provider names.**
The analysis cell reads `data/end_to_end_results.json`. The checked-in copy is a recorded run with two providers, "Haiku: T-0.0" for Claude 3 Haiku and "3.5 Sonnet: T-0.0" for Claude 3.5 Sonnet, and it produces this output:

```
Overall Statistics:
Best Performing Provider: 3.5 Sonnet: T-0.0 (85.00%)
Worst Performing Provider: Haiku: T-0.0 (78.00%)
```

Running the Promptfoo eval again replaces that file. The new contents reflect the models listed in `promptfooconfig_end_to_end.yaml`, so check that configuration to see what was tested.

**Symptom: 81% matches neither 85% nor 78%.**
These figures come from separate evaluations. The 81% is the notebook's end-to-end accuracy for the Level 3 pipeline. The 85.00% and 78.00% are average scores per provider in the recorded Promptfoo run.